"I know there's a page that lists my chats so I can clear out a bunch, but I can't find it," said Marguerite, who runs a small pottery studio and uses Claude Max to draft class descriptions. She had been clicking around inside an open chat without luck.

The list she means is Recents, the place in Claude's consumer products (such as Claude Free, Pro and Max) where conversations can be deleted in bulk. To reach it, she hovers over the left side of her window and selects "View all". Once in Recents, she can hover over the old class drafts, check the selection box that appears on each, and click the "Delete Selected" button. This route applies to consumer plans; Claude for Work and the Anthropic API, as commercial products, have their own documentation.